The two values of `event_deltas[]`, the preview parameter of the beta Stream Events endpoint for Claude Managed Agents on Amazon Bedrock, behave differently. `agent.message` streams `content_delta` fragments of the response. `agent.thinking` is start-only: its preview signals that the agent has begun extended thinking, and the `agent.thinking` event itself marks the conclusion.

```http
GET /anthropic/v1/sessions/{session_id}/events/stream?event_deltas[]=agent.message
```